An associate at an investment bank has a week of valuation models, peer comparisons and a client presentation ahead. He asks whether Anthropic offers anything tailored to this work.

Just after launching Agent Skills, folders that package domain expertise for agents, Anthropic enhanced Claude for the financial services sector with skills for finance professionals. The DCF model builder constructs discounted cash flow models with proper WACC calculations and sensitivity analysis. Comparable company analysis generates comps tables with relevant multiples and benchmarking. Earnings analysis processes quarterly results and creates investment update reports. Initiation coverage builds comprehensive research reports with financial models. Due diligence structures M&A analysis with standardized frameworks. Pitch materials creates client presentations following industry standards.

His valuation maps to the DCF model builder, his peer table to comparable company analysis, and his presentation to pitch materials.